A 51% average resolution rate before any customization or tuning, and as much as 86% of a customer's support volume resolved with human-quality, personalized responses: these are the results that Anthropic's case study on Intercom reports for automated customer support. The first is the "out of the box" average and the second is an "up to" ceiling. Both figures belong to Fin, Intercom's Claude-powered AI agent for customer service.